**Combining an apps tag with Project grouping**

Daily buckets, or none at all, are the only options when a usage query groups by `claude_project_id` together with an apps tag. On its own, one apps tag is treated like Project grouping for date-range purposes. Next to a claude.ai Project tag or a second apps tag, it adds a dimension as far as the date-range limits are concerned, while the 5-dimension cap of `group_by[]` is unaffected. The apps tag is written `tags.claude_apps[<key>]`, and the rules belong to the Claude API's beta endpoint `GET /v1/organizations/analytics/usage`.